**Retention details are published feature by feature**

A developer comparing two Claude API features that both store data should read each feature's page. That page states what Anthropic holds and gives the retention duration if a specific one applies. Behind those details are a commitment and a goal. The goal is to give customers control over how long data is retained. The commitment is to purge retained data on the shortest practical time to live (TTL).